**Claude for Small Business: new workflows, integrations and training**

Claude for Small Business received new workflows and integrations in an Anthropic announcement titled "Claude for Small Business launches new workflows, integrations, and training programs." Anthropic described the additions as help for owners in running and growing their business. In the same announcement, the company kicked off the next leg of its Claude SMB tour, which includes free partner webinars and community-run workshops.